`web_fetch_20250910` is the basic version of the Claude API's web fetch tool. In the Anthropic Python SDK, that versioned identifier is the value of `type`, while `name` is simply `web_fetch`. Adding `"max_uses": 5` restricts Claude to five fetches in the turn, failed ones included. (A turn resumed with a resumption token under the beta Resumable Messages feature is limited per request instead.)

```python
import anthropic

client = anthropic.Anthropic()

response = client.messages.create(
    model="claude-opus-5-6",
    max_tokens=4096,
    messages=[
        {
            "role": "user",
            "content": "Please analyze the content at https://example.com/article",
        }
    ],
    tools=[{"type": "web_fetch_20250910", "name": "web_fetch", "max_uses": 5}],
)
print(response)
```